The cleanup path of crm-autopilot, a skill in Anthropic's Small Business plugin, is laid out as six steps in its worked deal example. Step 1 identifies the intent, Step 2 gathers context, and Step 3 resolves the deal and its contacts. Step 4 walks the cleanup checklist, Step 5 is an approval gate where the skill waits for the user, and Step 6 executes the items the user approved. After the sixth step, the skill reports what it wrote to HubSpot.